# Beta and non-beta features in the Claude API Java SDK

The Java SDK for the Claude API offers two paths for sending messages. `client.messages()` works with the types in `com.anthropic.models.messages`, and `client.beta().messages()` works with the types in `com.anthropic.models.beta.messages`. Each package has its own `MessageCreateParams`, so the import has to match the path being called.

Three features belong on the beta path: context editing, the MCP connector and task budgets. The non-beta group is larger. It holds user profiles, Agent Skills, cache diagnostics, generated files, the memory tool, programmatic tool calling, strict tool use, tool search and web search.

**Context editing** applies an edit strategy to the conversation's context. The request builder takes `.contextManagement(BetaContextManagementConfig.builder()...)`, and the strategy inside that configuration is either a `BetaClearToolUses20250919Edit` or a `BetaClearThinking20251015Edit`.

**The MCP connector** attaches an MCP (Model Context Protocol) server to a request. It needs a pair of builder calls, one for the server and one for the toolset that refers to the server by name:

```java
.addMcpServer(...)
.addTool(BetaMcpToolset.builder().mcpServerName(...).build())
```

**Task budgets** sit inside the output configuration. A `BetaTokenTaskBudget` goes into a `BetaOutputConfig`, which is then handed to the request:

```java
.outputConfig(BetaOutputConfig.builder().taskBudget(BetaTokenTaskBudget.builder()...))
```

The class names for these three features all begin with `Beta`, which helps when reading unfamiliar code. A request that mentions `BetaContextManagementConfig`, `BetaMcpToolset` or `BetaTokenTaskBudget` should be built with the beta `MessageCreateParams` and sent through `client.beta().messages()`.